**`mcp-tunnels-2026-05-19` and `org:manage_tunnels`**

This beta header and scope go with the previous Admin API surface for MCP tunnels on Claude Platform (research preview). That surface is deprecated, though it continues to work during a migration window. Migration replaces three values:

| Item | Previous | Current |
| --- | --- | --- |
| Path | `/v1/organizations/tunnels` | `/v1/tunnels` |
| Beta header | `mcp-tunnels-2026-05-19` | `mcp-tunnels-2026-06-22` |
| Token scope | `org:manage_tunnels` | `workspace:manage_tunnels` |

The scope is that of the Workload Identity Federation (WIF) token.